**Q: My web app's routing is broken on Domino and I suspect the proxy. What can the Domino Data Lab plugin for Claude check?**

The Domino Data Lab plugin in the Claude marketplace includes a slash command for proxy and routing trouble:

```
/domino-debug-proxy
```

It debugs Domino proxy and routing issues for web applications by looking for misconfigurations in three files: `vite.config.js`, `package.json`, and `app.sh`. If the cause of your routing problem is a wrong setting in one of those files, that is the kind of fault `/domino-debug-proxy` is meant to analyze.